**Q: I found a file called internal-investigation in Anthropic's legal plugins. What does it do?**

It is a skill in the employment-legal plugin (titled the Employment Counsel Plugin) in Anthropic's claude-for-legal GitHub repository. The skill is a shared reference framework for managing an internal investigation from intake through the final memo. It covers six areas: a privileged investigation log, document processing with needle-finding, source coverage tracking, Q&A against the log, memo drafting, and audience summaries. The document processing is meant to surface what matters in a document dump without burying the attorney. As with the rest of the employment-legal plugin, what it produces is a draft for attorney review, not a legal conclusion.